Accepting the data retention terms, switching the workspace to Standard data retention, and attaching your key all happen at one point for a Claude Platform organization on legacy zero data retention (Legacy ZDR). Treat that point as a commitment, because a workspace with a key attached can't have its retention turned off later. These three actions make up the attach step of customer-managed encryption key (CMEK) setup.